**Reasoning for decisions, output for the deliverable**

For a multi-section document, a large table or a complete code file, reasoning is best spent on understanding the request, checking the inputs and settling structure, not on a full first draft. Claude Fable 5.1 at `xhigh` or `max` effort can be told so, which shortens its thinking considerably on prose and code. The method is a note at the end of the user message that gives the actual `max_tokens` figure, 64,000 for example, as one limit for reasoning and reply. The note ends:

```text
Usually it is not needed to draft an output multiple times.
```